**Troubleshooting: Claude Code Analytics API results that look wrong although the call succeeded**

These entries concern data returned by `/v1/organizations/usage_report/claude_code`, the Admin API endpoint for Claude Code usage metrics on the Claude API.

**Symptom: a session that ended ten minutes ago is not counted.**
The data is not live. For consistency, metrics become available with a delay of up to 1 hour. Query again once that hour has passed.

**Symptom: I wanted a month and received one day.**
Metrics are aggregated daily, and `starting_at` names the one day to report. With `starting_at=2025-09-08`, the response covers that UTC date only. The parameter does not open a range, so a longer period takes one query per date.

**Symptom: the same person is listed three times.**
These are not duplicates. An actor, meaning a user or an API key, gets a separate record for each combination of `terminal_type`, `customer_type`, `subscription_type` and `is_remote` values on that day. Someone who worked in `vscode` and later in `tmux` has a record for each. Add the records up for a daily total rather than discarding any.

**Symptom: many colleagues are missing.**
You probably read only the first page; `limit` defaults to 20 records. Large result sets are delivered through stable, cursor-based pagination. Take the opaque cursor from the previous response's `next_page` field, keep the date unchanged, and send the cursor as `page`:

```bash
curl "https://api.anthropic.com/v1/organizations/usage_report/claude_code?\
starting_at=2025-09-08&\
page=page_MjAyNS0wNS0xNFQwMDowMDowMFo=" \
  -H "anthropic-version: 2026-10-21" \
  -H "x-api-key: $ANTHROPIC_ADMIN_KEY"
```

Because the cursor is opaque, pass it along exactly as received instead of composing one yourself.